**Decision Guide: When a Task Belongs to the blaxel-sdk Skill**

The Blaxel plugin in the Claude plugin marketplace provides agent skills for building and deploying AI workloads. Of its two skills, blaxel-sdk is the Blaxel SDK skill and blaxel-cli is the Blaxel CLI skill. The questions below help identify work that matches the description of blaxel-sdk.

**Does the task need a cloud sandbox to run code?** Creating cloud sandboxes is the main purpose given for blaxel-sdk. The marketplace listing calls these sandboxes microVMs, and running code is the first use it names for them.

**Does a dev server have to be started?** Starting dev servers (development servers) is the second listed reason to create a sandbox with blaxel-sdk.

**Is a live preview URL wanted?** Generating live preview URLs is the third sandbox use that the skill is meant for.

**Is the goal to deploy something other than a sandbox?** The blaxel-sdk skill reaches beyond sandboxes to four further topics:

- deploying AI agents
- deploying MCP (Model Context Protocol) servers
- deploying batch jobs
- Agent Drives

A task involving any of these four falls within what blaxel-sdk covers.

**Is the work about managing Blaxel resources from the command line?** That is the role the listing assigns to the plugin's other skill, blaxel-cli. Both skills are included in the same Blaxel plugin.